"Why would Anthropic let us use something that isn't finished launching?" asks the product manager of a karaoke venue's song-request app. The Java developer beside him has a narrower question: which class holds the switches for these previews?

The previews are the Claude API's beta features. Anthropic makes them available ahead of general release in order to collect early feedback and to test new functionality. A beta feature is enabled with a beta header, and the Anthropic Java SDK models those headers with the `AnthropicBeta` class:

```java
import com.anthropic.models.beta.AnthropicBeta;

AnthropicBeta beta = AnthropicBeta.CONTEXT_MANAGEMENT_2025_06_27; // context editing
```

A value like this goes to `.addBeta()` while the message parameters are built, and most beta features are called through `client.beta()`. The Features overview lists the availability of Claude's capabilities and tools, which tells the manager whether the one he wants is still in beta.